`policy-drafting`, a skill in the employment-legal plugin of Anthropic's anthropics/claude-for-legal repository, tells Claude to start by loading this configuration file:

```
~/.claude/plugins/config/claude-for-legal/employment-legal/CLAUDE.md
```

From it Claude is to take the jurisdictional footprint (where the company has employees) and the handbook's location and format. Five steps follow in order: scope the policy, run a jurisdictional scan, draft the core policy, write state supplements, and cross-check the result.